**Sending `user-profiles-billing-2026-10-01` only where it's needed**

The header value `user-profiles-billing-2026-10-01` opts a Claude API request in to linked billing, the part of Claude Platform OAuth that bills a customer's Claude organization. Linked billing is in beta on the Claude API. The header is required only on requests that send `billing_policy`, so an app's other requests can leave it off. Supported models include `claude-opus-5-6`, `claude-sonnet-5-6`, `claude-haiku-5-5` and `claude-fable-5-2`.